A recipe app inserts the current time into one tool's description on every request. The developer notices that nothing is ever reused: the tool list, the long system prompt and the chat history are all reprocessed, although only a few characters changed.

The cause is how prompt caching in the Claude API is ordered. The cache follows a prefix hierarchy, `tools` → `system` → `messages`, and a change at one level invalidates that level and everything after it. Tools come first, so modifying tool definitions invalidates the entire cache: tools, system and messages. A change at the `system` level reaches system and messages, and a change at the `messages` level reaches only messages.

The fix is to keep the `tools` array identical between requests and move the timestamp to a later level, such as the newest message. The tool and system prefixes then stay unchanged.